# Worked Example: Sorting the Privacy Starter Pack by Channel

This example takes the starter pack that the reg-feed-watcher Regulatory Source Catalog suggests for a privacy-focused in-house team (US and EU) and sorts its entries by how they arrive. The skill belongs to the regulatory-legal plugin in Anthropic's claude-for-legal repository, and the catalog's URLs were verified as of May 2026.

**The pack.** It has twelve entries: the Federal Register with FTC and HHS/OCR agency filters, FTC RSS, CFPB, California AG, CPPA, New York AG, EDPB, ICO, CNIL, DPC Ireland, IAPP and FPF.

**Entries without RSS.** Three of the twelve lack a feed. The California Privacy Protection Agency (CPPA) has an email list only, so the pack marks it "email". The New York AG and Ireland's DPC are each marked "page watch". The catalog calls the DPC critical for GDPR enforcement.

**Commentary entries.** The IAPP Daily Dashboard (`https://iapp.org/rss/daily-dashboard/`) is open RSS with curated global privacy and AI governance news. Some of its items are paywalled, and the catalog ranks it highest in signal-to-noise for privacy teams. FPF, the Future of Privacy Forum, supplies commentary, state law trackers and reports through a WordPress feed at `https://fpf.org/feed/`.

**Other bodies lacking feeds.** Outside the pack, the catalog lists NYDFS and Germany's BfDI as HTML only. The Illinois, Colorado, Connecticut, Virginia and Massachusetts attorneys general, like New York's, publish HTML press-release pages with no RSS.

**Extending the pack.** A regulator absent from the catalog goes into the user's regulatory-legal CLAUDE.md. If it has a feed, its name, URL, format and coverage are entered under "Feed configuration → Direct regulator feeds". Otherwise it is placed under "Sources without feeds", with a choice of manual, email or change detection.